**A 400 that doesn't say which attachment is wrong**

A documentation-site generator used to hand its agent a GitHub repository with each job. After moving tool execution to the team's own machine, creating a session returns a 400 error:

```text
Environment env_... is a self-hosted environment. `resources` are not supported with self-hosted environments.
```

The wording suggests that nothing can be attached, but the rule is narrower. Claude Managed Agents self-hosted sandboxes (beta) support `memory_store` resources only. The API rejects any session on a self-hosted environment that includes a `file` or `github_repository` resource, and the message mentions `resources` in general without naming the offending type.

The fix is to remove the `github_repository` resource, along with any `file` resource, and keep memory stores if the session uses them. Input files are staged for the session instead.